Store operators keep the final say over the changes that an AI agent proposes on its own initiative, because nothing from such a suggestion goes live until a person has approved it. The agent's part is to watch the store and make suggestions. This human approval step is how Anthropic designed the merchant agent in its commerce blueprint for Claude.